**Q: Can I hard-code one constant, something like `MIN_CACHE_TOKENS`, to decide whether a Claude prompt is worth marking for caching?**

A single constant will be wrong for some models. Claude prompt caching stores the prefix, meaning everything up to a `cache_control` marker, only when that prefix reaches a minimum length. The minimum depends on the model and runs from 512 tokens up to 4096 tokens, so key the value by model.

Falling short is easy to miss. The Claude API accepts the marker, returns a normal response and raises no error. The only trace is `cache_creation_input_tokens: 0`, which means that nothing was written to the cache. When you see that zero on a short prefix, compare its length with the minimum for the model you called.